Staff at a forty-person architecture firm each sign in to Claude separately, and the office manager wishes they could use the same company login they already use for other work applications. The feature that does this is single sign-on (SSO), where people log in through the company's Identity Provider (IdP), a login service such as Okta or Google Workspace.

Whether the firm can use it depends on its account type. SSO is available for Claude Team plans, Claude Enterprise plans, and Claude Console organizations. The firm is on a Team plan, so it qualifies. The office manager's next move is to find the plan's Owner or Primary Owner, since only those roles can set SSO up on Team and Enterprise plans. In a Console organization, the required role is Admin.